**Simple compaction, step by step**

Simple compaction is the client-side method recommended for Claude API conversations on models with preserved thinking, such as Claude Fable 5.2 and Sonnet 5.5+. It has three parts:

1. When the conversation becomes too long, summarize it into one message.
2. Begin the next request with that summary and the new user turn.
3. Replay nothing older, neither turns nor thinking.

Since the summary is a plain user message, no thinking remains for the check to reject.